Sixteen of 18 reports passed an Anthropic internal test in which one invented figure or quote was enough to fail. The reports covered a company's quarterly performance and had to be built solely from a saved web snapshot where the earnings release was difficult to find, with an automated grader comparing each figure and quote to the snapshot's pages. Claude Opus 5.5 wrote the reports across effort settings, and Anthropic published the result on November 12, 2026 as evidence of the model's care with figures and sources.